The `audit.md` guide, part of the eval-audit-and-sweep skill in Anthropic's `anthropics/cwc-workshops` repository, makes a claim about unexpected evaluation results. In practice, it says, the most surprising results usually turn out to be bugs in the eval rather than facts about the model being tested. From this the guide concludes that an hour of auditing upfront "routinely saves days of chasing phantom differences."